`scan_pending` and `scan_failed` are two error codes of the Claude Enterprise Plugins API, both tied to the content scan of a plugin version. `scan_pending` comes with status `409` and means the version's `content_scan` reads `processing`; retry once the scan finishes. `scan_failed` comes with status `400` and means the scan blocks the version, so it cannot be served to members. After `scan_failed`, you can choose another version.